social-content-calendar is the calendar skill in Social Posts Skills - Automations.app, a plugin of Agent Skills listed in the Claude marketplace. It develops two things: a realistic organic social editorial calendar and an approval workflow. Both are based on three inputs, which are themes, production capacity and known goals.